**First week with this API, so bear with me! I'd like Claude to summarize a report and show me just the words of the reply. What does the whole Python script look like?**

Upload the report with the Files API, reference it in a message, then print the text blocks:

```python
import anthropic
from pathlib import Path

client = anthropic.Anthropic()
uploaded = client.files.upload(file=Path("report.pdf"))

response = client.messages.create(
    model="claude-opus-5-6",
    max_tokens=16000,
    messages=[{"role": "user", "content": [
        {"type": "text", "text": "Summarize the key findings in this report."},
        {"type": "document", "source": {"type": "file", "file_id": uploaded.id}},
    ]}],
)
for block in response.content:
    if block.type == "text":
        print(block.text)
```

The reply arrives as blocks in `response.content`, so the loop keeps those whose type is `"text"`. No beta header is required, only SDK 0.124.0 or later. The report's content is billed as input tokens, and the Files API isn't available on Amazon Bedrock or Google Vertex AI.